# Priority or standard capacity for a Claude batch request

Anthropic offers different levels of service for Claude API requests, and a request in a Message Batch (`POST /v1/messages/batches`) has a setting that decides between priority capacity, when that is available, and standard capacity. The setting takes one of two strings, `"auto"` or `"standard_only"`, and can be left out. It is the `service_tier` field of the request's `params`.

```json
"service_tier": "auto"
```